The RAG prompt (retrieved example tickets, no chain-of-thought reasoning) in the Claude Cookbook guide "Classification with Claude" scored about 89–94% across temperatures in a Promptfoo evaluation recorded on the older `claude-haiku-4-5` model: 94.12% at T=0.0 and 89.71% at T=0.8. The Simple prompt stayed around 70% at every temperature. The guide takes that as confirming that, without RAG or chain-of-thought, the model relies primarily on the category definitions. Temperature results apply only to this recorded run, since current Claude models do not accept `temperature`.